Step 3 of Anthropic's `k12-check-for-understanding` skill scopes the check to one learning component, meaning one of the several separable ideas that a standard holds. The skill's reason is that scoping to one gives more actionable signal. Claude is told to review every component returned in Step 2, if available, and to select the most assessable one. That component is a genuine decision point in student understanding, is probeable with 1–3 items, and separates students at different levels of understanding.